# Who owns what: responsibilities around files on self-hosted Claude Managed Agents

Running the Files API on a self-hosted Claude Managed Agents server, where it is in preview, leaves several jobs with the operating team. This list assigns them for a Kubernetes deployment whose file store, the home of each file's contents, is a bucket.

**The team lead obtains access.** Requests for self-hosted Claude Managed Agents go to the Anthropic account team. Engineers who are members of a Claude Console organization that already has access sign in to the Claude Console and switch to it.

**The cloud engineer creates the bucket.** It is private and dedicated to this purpose, and it carries no rules that delete, archive or lock objects. On AWS it lives in the same account as the server's identity. The engineer also grants the server's workload identity its access: the Storage Object User role on Google Cloud Storage, the Storage Blob Data Contributor role on Azure Blob Storage, or, on Amazon S3, permission to get, put, delete and list objects and to abort multipart uploads.

**The backup owner covers two things.** Database backups contain no file contents, so the store needs a backup of its own. The server also leaves those contents unencrypted, which makes encrypting the store an operator task.

**The staging owner stays out of the store.** Staging environments are sometimes built from a copy of the production database, and a server running on such a copy can delete your files. Access to the store goes to one deployment only, so the staging server receives no grant on the production bucket.